"Connection failed" with a retry button, shown in the "Connectors" menu of Claude for Excel, PowerPoint, Word or Outlook, is what users get when a remote MCP server that connects at load time can't be connected. Such a server has no "Connect" button, and the add-in sends it only the configured `headers`. On a third-party platform, the setting in the server's `mcp_servers` entry that produces this behavior is `discover: false`.

```json
{
  "url": "https://tools.example.com/mcp",
  "headers": { "X-Api-Key": "sk-tools-xxxxx" },
  "discover": false
}
```